**Decision Guide: Deployment Wrapper or Evaluation Wrapper for Claude Ticket Routing?**

Anthropic's Python example of ticket routing on the Claude API has two versions of one function. Both ask Claude for a summary of a support ticket and an intent, the label used to decide who gets the ticket. They differ in inputs, outputs and treatment of a refusal, which is a response whose `stop_reason` is `"refusal"` because Claude declined the request.

| | Deployment version | Evaluation version |
|---|---|---|
| Signature | `classify_support_request(ticket_contents)` | `classify_support_request(ticket_contents, actual_intent)` |
| Returns | `summary, intent` | `summary, intent, correct, usage` |
| On refusal | Raises an error | Records a wrong answer |

**Pick the deployment version to route incoming tickets.** Its only input is the ticket text as a string. When a traditional ML automation is already in place, adopt that automation's signature rather than this one. A refusal halts the function before parsing, since a declined response offers no complete text to work with:

```python
if message.stop_reason == "refusal":
    raise RuntimeError("Claude declined to classify this ticket.")
```

**Pick the evaluation version to score the prompt on test cases.** Each test case supplies the known label as `actual_intent`, and the function checks Claude's prediction with `correct = actual_intent.strip() == intent.strip()`. A refusal returns values instead of raising:

```python
usage = message.usage
if message.stop_reason == "refusal":
    return "", "", False, usage
```

The `False` marks the ticket as misclassified, and the run continues to the next test case, so a single declined request cannot end the evaluation. Token usage is still returned because some refusals are billed.